A film post-production house once had a nightly job fail for weeks because of a mistyped path. Its engineer, who just linked the render-queue server to claude.ai, wants to see the certificate refresh job work before trusting it to a scheduler.

The renewal command for a Claude Enterprise MCP tunnel on Docker Compose should be tested once before it is scheduled. Replace the placeholder with the deployment directory's real path and run it:

```bash
cd /path/to/mcp-tunnel && docker compose run --rm -T setup renew-cert --output=dir:/data --renew-before=720h
```

On a new install, the log shows `server certificate not yet due for renewal; skipping`. That line is the expected result, since the 90-day certificate is renewed only when 30 days or less remain. After the test, schedule the command daily. Installs that use your own server certificate skip both the test and the schedule.